**Audit finding: a Claude federation rule that trusts more GitHub Actions runs than intended**

*Context.* In Workload Identity Federation (WIF), an Anthropic federation rule decides which GitHub Actions runs may exchange their GitHub identity token for a Claude API access token. The rule matches on the token's claims, including `sub`.

*Observation.* The reviewed rule set `subject_prefix` to `repo:your-org/your-repo:*` with no `ref` constraint, although only pushes to `main` call Claude.

*Why it matters.* The end of `sub` differs by event. A branch push produces `repo:<owner>/<repo>:ref:refs/heads/<branch>`, a pull-request run produces `repo:<owner>/<repo>:pull_request`, and an environment-gated deployment produces `repo:<owner>/<repo>:environment:<name>`. The wildcard form spans these event types. It is appropriate only when one rule must match several event types from the same repository, and then it should be paired with a `claims.ref` constraint. Neither condition was met here.

*Remediation.* Narrow the rule as far as the workload allows:

```json
{
  "name": "gha-main",
  "issuer_id": "fdis_...",
  "match": {
    "subject_prefix": "repo:your-org/your-repo:ref:refs/heads/main",
    "audience": "https://api.anthropic.com",
    "claims": {
      "repository_owner": "your-org"
    }
  },
  "target": {
    "type": "service_account",
    "service_account_id": "svac_..."
  },
  "workspace_id": "wrkspc_...",
  "oauth_scope": "workspace:developer",
  "token_lifetime_seconds": 600
}
```

The `match` object checks three things here: the subject, the audience and, through `claims`, token claims other than `sub`. This version uses `claims` to pin `repository_owner`, and a `ref` constraint would go in the same object.

*Fields outside `match`.* The rule points to its issuer with `issuer_id` (`fdis_...`) and targets a service account (`svac_...`). It also names a workspace (`wrkspc_...`), grants the `workspace:developer` OAuth scope and sets `token_lifetime_seconds` to 600.